**Grounding a reply to a vendor in the contract**

To answer a vendor's legal question from a template, an in-house legal team needs to know which vendor is involved, exactly what question is being addressed, which contract provisions are relevant and, where one applies, which agreement to reference. The agreement is the only one of the four marked "if applicable". Claude is told to gather all of this from the user during the Gather Specific Details step of `/legal-response`, one of the skills in Anthropic's Legal Productivity Plugin.